`az ad sp show` retrieves the `id` of Anthropic's service principal when creating it fails with an "already exists" error during the Azure Key Vault setup for Claude's customer-managed encryption keys (CMEK). Try the create command first and copy `id` from its output; the show command is the fallback.

```bash
az ad sp create --id 8635ae1a-3e5d-44e8-a4ed-e0f614466f87

az ad sp show --id 8635ae1a-3e5d-44e8-a4ed-e0f614466f87 --query id -o tsv
```

For a check in the Azure portal, open **Microsoft Entra ID > Enterprise applications**, clear the default application-type filter, and search for `anthropic-cmek-client-us`.